**What happens when `channelsEnabled` is disabled or unset**

`channelsEnabled` is the managed setting that lets Claude Code channels deliver messages. Organizations need it on claude.ai Team and Enterprise plans and on Console when they deploy managed settings. If it is disabled or unset in such an organization, a channel's MCP server still connects and its tools still work, but channel messages don't arrive in the session. Claude Code shows a startup warning telling the user to have an admin enable the setting. Channels are in research preview.